**Zoom plugin, Android JS bridge: does the common handler pass its event along as a JSON string?**

It does. In the Android virtual-agent example of the Zoom plugin, from Anthropic's knowledge-work-plugins repository, the injected JavaScript assigns an object with two handlers to `window.zoomCampaignSdk.native`. Each handler exposes a function called `handle`:

```javascript
window.zoomCampaignSdk.native = {
    exitHandler: { handle: function() { AndroidExit.handleExit(); } },
    commonHandler: { handle: function(e) { AndroidCommon.handleCommon(JSON.stringify(e)); } }
};
```

`commonHandler` receives an event `e`, serializes it with `JSON.stringify(e)`, and hands the resulting string to `AndroidCommon.handleCommon`. The other one, `exitHandler`, takes no argument and simply calls `AndroidExit.handleExit()`.